Dr. Okafor heads a materials testing lab and has limited time with the group that discusses ratings. She must decide whose ratings to raise, how to argue for one chemist's advancement, and which pay actions to propose.

Three parts of the calibration template in the `performance-review` skill, from Anthropic's human-resources plugin, guide those decisions. She gets the template with `/performance-review calibration`.

Calibration Discussion Points asks why an employee's rating may need discussion, and its examples are a borderline case, a first review at level or a recent role change. A technician who switched roles in the spring would fit. Promotion Candidates records current level, proposed level and a justification made of evidence of next-level performance, which is what her chemist's case needs. Compensation Actions lists promotion, equity refresh, market adjustment or retention, each with a reason why.